# Cost note: what pinning inference to the US adds on Claude Platform on AWS

A finance estimate for Claude Platform on AWS needs one input that is set in application code or workspace settings: the inference geography, meaning the set of data centers in which the model may run.

| Geography | Where inference runs | Price |
| --- | --- | --- |
| Global | Any Anthropic-operated data center worldwide | Standard |
| US | US data centers only | 1.1x multiplier |

Suppose a month of inference would cost $2,000 at standard pricing. Run entirely in the US geography, the same traffic costs 2,000 × 1.1 = $2,200.

The Python SDK selects the US geography with one argument:

```python
from anthropic import AnthropicAWS

client = AnthropicAWS()
message = client.messages.create(
    model="claude-opus-5-6",
    max_tokens=1024,
    inference_geo="us",
    messages=[{"role": "user", "content": "Hello!"}],
)
print(message)
```

`AnthropicAWS` takes its region and workspace ID from the `AWS_REGION` and `ANTHROPIC_AWS_WORKSPACE_ID` environment variables. The `inference_geo` argument is accepted only by Claude 4.6 and later models, which include Claude Opus 5.6 as used here.

Two assumptions commonly distort the estimate. The first is that a workspace in a US AWS region already runs inference in the US. The region pins nothing about inference, and staying inside US data centers takes the US geography with its multiplier. The second is that a call without `inference_geo` is always billed at the standard rate. That holds when the workspace has no `default_inference_geo`, because the request then falls back to Global. When a default is configured, the request uses that geography instead.